Teachers click a button and get a full semester's curriculum as one document. The developer behind this planner never shows partial text, so a single request and reply seemed right. With `max_tokens` at 30,000, though, the Anthropic TypeScript SDK throws an `AnthropicError` without sending anything, because it refuses non-streaming Messages requests whose `max_tokens` is greater than 21,333 when no `timeout` is set.

Streaming is the recommended way around this error, and it doesn't force the app to handle fragments. The developer calls `client.messages.stream()` and then `finalMessage()`, which gives the complete message:

```typescript
const client = new Anthropic();

const stream = client.messages.stream({
  max_tokens: 30000,
  messages: [{ role: "user", content: "Plan a semester of biology." }],
  model: "claude-opus-5-6"
});
const message = await stream.finalMessage();
```

A developer who prefers to read the individual events can pass `stream: true` instead.